# Decision guide: pre-approve, ask, or deny an in-process MCP tool

This guide applies to the TypeScript Agent SDK and to tools on an in-process MCP server. A policy is an `McpServerToolPolicy` entry in the server config's `tools` list, which needs Agent SDK v0.3.301 and Claude Code v2.1.301 or later.

**To pre-approve the tool,** add it to `allowedTools`. Writing `permission_policy: "always_allow"` does nothing, because in-process servers ignore that value.

**To review Claude's calls,** choose `always_ask`. Every call Claude makes then needs approval, even when an `allowedTools` entry or allow rule matches it. The request goes to your `canUseTool` callback or your `permissionPromptToolName` tool, unless it is decided earlier:

- A mod in a plugin you load can approve it.
- `dontAsk` mode denies it, unless a mod approved it.
- `auto`, `plan` and `bypassPermissions` modes can approve it before your callback sees it.

This choice assumes that something can answer the request. With neither `canUseTool` nor `permissionPromptToolName` supplied, or with `permissionPrompts` set to `'none'`, a call still waiting for approval is denied. The exception is a `PermissionRequest` hook that allows it.

**To keep Claude away from the tool,** choose `always_deny`. Claude Code takes the tool out of Claude's context whatever the permission mode, and `bypassPermissions` is no exception. That removal needs Claude Code v2.1.324 or later, a higher minimum than the list itself has.

**One limit covers both policies.** They govern the calls that Claude makes. A mod's own call to the tool can run without your approval under `always_ask` and under `always_deny`.